The claude.ai notice "Limit of 10 tunnels reached" tells a Claude Enterprise organization that it is at its maximum number of MCP tunnels. The tally includes every tunnel that hasn't been archived, and each research preview tunnel in claude.ai is counted among them while it stays unarchived. Tunnels that have been archived are left out of the 10.